`helper`, `documents` and `claude-tools` each illustrate a kind of Agent Skill name to avoid. `helper`, like `utils` and `tools`, is vague. `documents`, like `data` and `files`, is overly generic. `claude-tools`, like `anthropic-helper`, contains a reserved word: the `name` field in a Skill's `SKILL.md` frontmatter cannot contain `anthropic` or `claude`. A name such as `processing-pdfs`, which states the activity, has none of these three problems.